# Review of a proposed Claude Code project settings file

A teammate proposes this `.claude/settings.json`. The description says that the goals are to keep transcripts for years and to make WebFetch work on a network that blocks traffic to Anthropic. It also asks whether `feedbackDrafts` should be added.

```json
{
  "cleanupPeriodDays": 0,
  "skipWebFetchPreflight": true
}
```

**`cleanupPeriodDays`: change required.** This key is the number of days that Claude Code keeps session transcripts and other application data. Its minimum is `1`, so `0` fails validation and does not mean "forever". Long retention needs a large value, for example `3650`.

**`skipWebFetchPreflight`: correct, with a follow-up.** The key is allowed in any settings file. When it is unset or `false`, Claude Code runs the WebFetch domain safety check, which sends the requested hostname to `api.anthropic.com` ahead of the fetch. Setting `true` suits environments that block traffic to Anthropic, including Amazon Bedrock, Google Cloud's Agent Platform or Microsoft Foundry deployments with restrictive egress. The cost is that WebFetch then attempts any URL with no blocklist lookup. If the team wants to restrict the reachable domains, the change should come with `WebFetch` permission rules.

**`feedbackDrafts`: do not add.** The setting was removed on December 7, 2026, along with the Claude-drafted feedback feature.

The revised file:

```json
{
  "cleanupPeriodDays": 3650,
  "skipWebFetchPreflight": true
}
```